**sec-default and a server name that folds to nothing**

Claude Code's sec-default mod compares names at `tool.register` after folding them, which lowers the case and reduces punctuation and separators to `_`. An MCP server name with no letter or digit in it folds to nothing, and such a name cannot be told from any other. For as long as the organization's policy names a server like that, the mod refuses every registration from the `user` tier, which holds the plugins a person installs.